**Bedrock models that require verification by Anthropic**

Verification through one of Anthropic's programs, for instance the Cyber Verification Program, is a precondition for using two Claude models on Amazon Bedrock. An organization that hasn't been verified can't use them. The restriction is labeled limited availability, and the models under it are Claude Mythos 5.1 and Claude Mythos 5.2, whose base IDs are `anthropic.claude-mythos-5-1` and `anthropic.claude-mythos-5-2`.